**Workspace object dates: Unix numbers or strings? And what does the compartment ID look like?**

Strings, in the example response for the Claude API's Update Workspace endpoint (`POST /v1/organizations/workspaces/{workspace_id}`). Both `created_at` and `archived_at` are timestamp strings with a date, a `T`, a time with six fractional digits and a trailing `Z`. The `compartment_id` field is a string too, written as a hyphenated UUID-style value:

```json
{
  "archived_at": "2024-11-01T23:59:27.427722Z",
  "compartment_id": "f8a7b6c5-4d3e-4f1a-8b9c-0d1e2f3a4b5c",
  "created_at": "2024-10-30T23:58:27.427722Z"
}
```

This excerpt leaves out the Workspace object's other fields. The example `compartment_id` carries no text prefix, unlike the Workspace's `id` in the same response, which begins with `wrkspc_`.